**Q: I maintain a per-model capability table for our Claude API wrapper. Which columns does thinking need?**

At least four, since these parts of the thinking feature are specified model by model:

| Column | What it records |
|---|---|
| `thinking` values | What the model does with each value of the `thinking` field |
| Earlier blocks | Which earlier thinking blocks the model keeps |
| Progress updates | Whether the model writes progress update blocks |
| Extended thinking | Whether the model supports extended thinking |

Fill in every cell from Anthropic's reference for that particular model. A row copied from another Claude model can be wrong in any of the four columns, so add a fresh lookup to your process whenever a new model joins the table.